**Where the `httpx` alias goes in an app using Anthropic Python SDK v1**

Amara, who builds a recipe chatbot, placed `httpx2.alias_httpx()` at the bottom of her import block after upgrading the Anthropic Python SDK to v1. The program now stops with a `RuntimeError`, because a module above that line had already imported `httpx`.

SDK v1 runs on `httpx2`, and the alias call makes `import httpx` resolve to that package for the whole process. It must run before any import of `httpx`, so it belongs on the very first lines of the entry point:

```python
# the very first lines of your entry point
import httpx2

httpx2.alias_httpx()

import httpx  # this is now the httpx2 module

assert httpx.Client is httpx2.Client
```

The later `import httpx` yields the `httpx2` module, which is why the assertion holds. This pattern is for applications such as Amara's; a library should never call it for its users.